**Q: Does MCP tool search in Claude Desktop work with every Claude model on Google Cloud's Agent Platform?**

It has a model condition. On Google Cloud's Agent Platform deployments of Claude Desktop on 3P (third-party deployments) with no custom base URL, MCP tool search applies to Claude 4.5 and later models. Tool search is the feature that loads MCP tool schemas on demand rather than inlining every schema into the context window.

The app version matters as well. From Claude Desktop 1.49585.0, tool search is on by default for this setup and you don't need the `toolSearchEnabled` key. On earlier app versions it is off by default, and `toolSearchEnabled` turns it on.